**Q: Our integration has always sent user IDs plus an updated-after time to the Claude chat listing endpoint. That's still the supported pattern, right?**

It is deprecated. On the Claude API's `GET /v1/compliance/apps/chats`, combining `user_ids[]` with any `updated_at.*` filter (`gt`, `gte`, `lt` or `lte`) is deprecated, and such requests are rejected with HTTP 400 after 2026-09-22. The related pairing of `user_ids[]` with `order_by=updated_at` is already rejected.

The replacement depends on what you need. For polling by update time, omit `user_ids[]`, set `order_by=updated_at` and page with the `after_id` cursor. For per-user listings, keep `user_ids[]` with the default `order_by` and use `created_at.*` filters or no time filter.